**Could I pre-screen Claude Tag Bundles for editability by checking their targets first?**

That screen would miss cases. A Bundle target records one Bundle attached to one Slack channel or Slack workspace, and most unsupported attachments have no target. A Bundle whose targets look ordinary can still return `400` `bundle_attachment_not_supported` from the Claude Tag API (beta, Claude Enterprise only), so handle that error in your code.

These attachments leave a Bundle changeable:

* Channels
* Group direct messages
* Workspaces
* Slack defaults, which are Claude Tag's **Slack** page in claude.ai
* Channel rules, which apply a Bundle to channels by name

Most other attachments, such as one to a project or to an Enterprise Grid as a whole, are unsupported.